**Q: I run a sales development team. How does the Brand Voice plugin's tone matrix treat a first cold message, a discovery call and a follow-up email?**

All three are set at medium formality in the Tone-by-Context Matrix of the guideline template in Tribe AI's Brand Voice plugin for Claude Cowork. They differ in energy and technical depth:

| Context | Formality | Energy | Technical Depth | Key Principle |
|---|---|---|---|---|
| Cold outreach | Medium | High | Low | Hook fast, earn attention |
| Discovery calls | Medium | Medium-High | Medium | Ask more than tell |
| Follow-up email | Medium | Medium | Low-Medium | Add new value each touch |

Cold outreach has the most energy and the least technical detail. Discovery calls go deepest of the three, and follow-ups have the lowest energy setting.